**How can I distinguish a cut-off stream from a finished turn? Both just fall out of the loop.** *Experienced C# dev, new to Claude Managed Agents.*

Loop exit tells you nothing, since a Managed Agents (beta) stream can end while the turn is still running. Keep a `done` flag that only two things set: a terminated event, or an idle event that doesn't require action. If it's still false after `await foreach`, reconnect, and don't send the message again. Log the idle event's stop reason and `StopDetails` as well, because the details can reveal a refusal.

```csharp
case BetaManagedAgentsSessionStatusIdleEvent idle:
    Console.WriteLine($"Idle: {idle.StopReason.Type.Raw()} {idle.StopDetails}");
    done = idle.StopReason.Value is not BetaManagedAgentsSessionRequiresAction;
    break;
case BetaManagedAgentsSessionStatusTerminatedEvent:
    done = true;
    break;
```

```csharp
// After the loop:
if (!done) throw new IOException("The stream ended before the turn did; reconnect.");
```